A business-school lecturer preparing a class on small deal teams needs an example of how much a very small group of bankers can close in a single year.

OffDeal, an AI-native investment bank that advises founder-led businesses making $1 to $20 million in annual profit, offers that example. Anthropic's OffDeal case study reports that in its first year the firm closed eight deals totaling $91M in transaction value with a team of two bankers. The case study sets this figure against a market where a single deal typically takes 9 to 12 months. For the lecture slide, the numbers belong together: eight deals, $91M, two bankers, first year, and a typical 9 to 12 month timeline per deal. OffDeal uses AI across virtually every stage of a deal, from originating clients to running diligence.